**Countdown to a training session that uses the Claude Console**

A platform team will train six people, all holding `roles/claude.admin`, on the Claude Console of Claude Models on Google Cloud (Anthropic managed) on Thursday. Google handles the Claude Console as a third-party app, so the Google Workspace side is prepared first.

**Monday: check the policy.** In the Google Admin console, look at **Unconfigured third-party apps** under **Security > Access and data control > API controls > Settings**. Unless it reads **Allow users to access any third-party apps**, Google can block attendees instead of showing them its consent screen. If the company restricts Google services, the app might need allowing for that reason too.

**Monday: find the right person.** The change needs an administrator with the **Service Settings** privilege. List the organizational units the six attendees belong to.

**Tuesday: allow the app.** Begin at **Security > Access and data control > API controls**, then take the route that matches the app's state.

- Not configured yet: **Manage App Access**, then **Configure new app**, searching for this client ID:

  ```text
  713353885684-ipfv4m15r2hpjl35kb76napu1lghk3mc.apps.googleusercontent.com
  ```
- Listed under **Configured apps** in **Manage App Access**: point to it and click **Change access**.
- Requested by someone: **Apps pending review**, point to the app, then **Configure access**.

Each route ends at the **Scope** and **Access to Google data** choices. For **Scope**, covering just the attendees means clicking **Select org units**, then **Include organizations**, checking each unit from Monday's list, and clicking **Select**. Keeping the top organizational unit selected would cover everyone.

**Wednesday: wait and test.** The change may need as long as 24 hours, which is why it isn't scheduled for Thursday morning.